Pulling strings out of JSON field by field has become the messiest code in a wedding-venue assistant. Each time Claude requests a forecast, the developer's Java handler digs `location` and `unit` out by hand, although a `GetWeather` class with those fields and an `execute()` method already exists.

The beta messages API of the Anthropic Java SDK removes that step. A request from Claude to run a tool (one of the app's functions) arrives as a `BetaToolUseBlock`, and `BetaToolUseBlock.input(Class<T>)` parses its JSON parameters into an instance of the class that defines the tool. The handler confirms the name, parses, then runs the class's own method:

```java
private static Object callTool(BetaToolUseBlock toolUseBlock) {
    if (!"get_weather".equals(toolUseBlock.name())) {
        throw new IllegalArgumentException("Unknown tool: " + toolUseBlock.name());
    }

    GetWeather tool = toolUseBlock.input(GetWeather.class);
    return tool != null ? tool.execute() : new Weather("unknown");
}
```

The last line guards against a `null` result by returning a fallback `Weather`, the app's result class.